Every Monday, an accounts clerk at an Enterprise organization copies totals from a vendor portal into a web form. She would rather show Claude the clicks once than write them out. A colleague on a personal Max plan wants the same thing and can't find the option.

The feature is workflow recording in Claude in Chrome, Anthropic's browser extension. It exists only in the classic side panel, the older panel that some Enterprise organizations still have. If the clerk's panel is classic, she can record there.

Her colleague's side panel runs as a Claude Cowork session, and a Cowork side panel can't be switched back to the classic one. The same limit applies to any Enterprise user whose panel already runs as Cowork. On Pro, Max, Ultra, and Team plans, the alternative is to record a skill in Claude for Mac.